Budget removal, sent as `budget: null`, is how a running Claude Managed Agents session resumes once its usage has come to include a model without a list price. In that situation the platform rejects attempts to change the cap, because unpriced models cannot be budgeted. The step has a lasting cost: removing a session budget is one-way, so the session continues without a cap and cannot be given one again.